**`Read(path)` as the path rule for Grep and Glob in Claude Code**

`Read(path)` is the Claude Code permission rule to write when a path restriction is meant for the `Glob` or `Grep` tool. `Read(docs/**)` takes the place of `Grep(docs/**)`, which is accepted but never matched.

```json
{
  "permissions": {
    "deny": [
      "Read(docs/**)"
    ]
  }
}
```

Used instead as an ask rule, meaning a rule that requires approval, `Read(docs/**)` prompts when Claude calls Grep or Glob on a matching path. It doesn't prompt when a search of a working directory above `docs` returns matching files.